After an admin at a wedding-invitation design service stopped Anthropic's team from reviewing a workspace's safety findings, a developer updated the internal runbook to say that the traffic is no longer checked at all. That line is wrong.

What the admin turned off is Anthropic Human Review, the step where approved Anthropic reviewers look at what monitoring finds. Automated safety monitoring is separate and keeps running. It checks prompts and responses for misuse, with no person seeing the content, on every Claude Platform workspace that uses Anthropic-managed storage or Enterprise Frontier Safeguards (the option for bringing your own storage and doing your own review). Workspaces on Legacy Zero Data Retention (ZDR) are the exception, because these systems don't monitor them.

The invitation service's workspace uses Anthropic-managed storage and isn't on Legacy ZDR, so the runbook should say that automated checks continue while human review is off.